**Which Claude Console pages respect my IAM policies on Claude Platform on AWS?**

The ones that read and write data through the AWS gateway, because that is where IAM actions for Claude Platform on AWS govern access. These pages go through it:

- Files, Skills, and Batches
- Sessions, Environments, Credential vaults, Memory stores, and Webhooks
- Encryption keys, a section of the Data retention page
- Workspaces, apart from spend limits
- Agents, apart from the **Observability** tab

The two exceptions skip the gateway and reach Anthropic directly, so IAM action checks don't apply to them. The **Observability** tab is where an agent's session analytics appear. A few controls on other pages also use the gateway: the **Request higher limits** button, the list on Agents overview, and the **Compliance API** toggle.